**Q: We have an e-signature tool connected. My understanding is that /signature-request can then send the request itself, not just draft something for me. Correct?**

Correct, provided the tool is connected. The /signature-request skill in Anthropic's Legal Productivity Plugin (anthropics/knowledge-work-plugins) refers to that tool by the placeholder `~~e-signature`. When it is connected, the skill instructs Claude to create the signature envelope or request, set the signing fields and the signing order, add any required initials or date fields, and send the document for signature.

Routing is the last of four steps, following document intake, the pre-signature checklist and signing configuration. The skill warns that documents should be verified as being in final form before they are sent.